# Timeline of a call to `JoinVideoSession` in the Zoom plugin's Unity example

`public async Task JoinVideoSession(string sessionName, string userName)` is the C# method shown in the Unity Session Join Pattern, an example of how a Unity project joins a Zoom Video SDK session. The example belongs to the video-sdk skill of the Zoom plugin for Claude, which is kept under `partner-built/zoom-plugin` in the anthropics/knowledge-work-plugins repository. A call to the method moves through these steps in order.

1. **Token.** The method obtains a token for the session and user with `await tokenClient.FetchVideoToken(sessionName, userName)`.
2. **Initialization.** The SDK is set up by `zoomSdk.Initialize(initParams)`.
3. **Subscription.** The statement `zoomSdk.OnSessionJoin += HandleSessionJoin` binds an event handler, meaning a method that responds to an event.
4. **Join.** The session name, user name and token go to `zoomSdk.JoinSession(sessionName, userName, token)`.
5. **Media.** Audio and video are started last, each through its own helper object:

```csharp
zoomSdk.GetAudioHelper().StartAudio();
zoomSdk.GetVideoHelper().StartVideo();
```

`GetAudioHelper()` supplies the object on which `StartAudio()` is called, and `GetVideoHelper()` supplies the one for `StartVideo()`. Both statements follow `JoinSession`, and the method ends with them.

Two notes that accompany the example cover what happens around this sequence in Unity's scene lifecycle. One says that Unity event handlers should be bound and unbound during that lifecycle, which applies to the handler subscribed in step 3. The other concerns scene reloads, when the code should guard against stale handlers.